A developer at a travel agency built a trip planner with several subagents on Claude Managed Agents. He wants to follow only the hotel subagent's steps in order, but filtering on the `conversation_id` he set in the SDK misses everything the agents did.

That value tags SDK spans only. On the Claude API's turn, model-request and tool spans, the OpenTelemetry attribute `gen_ai.conversation.id` holds something different: the thread ID. A thread is one agent's conversation inside a session. A single-agent session has one thread, and a multi-agent session has one per subagent.

In his observability backend he groups the API spans by `gen_ai.conversation.id` and sorts by start time, which reads one thread as a transcript. API spans arrive with `service.name=claude-platform` once a telemetry destination is registered in the Console. They are in beta and available on the Claude API only.